**When a plain setup rerun is the wrong repair**

Before repeating setup on a Claude Enterprise MCP tunnel, ask two things: does this run need a token, for example to add setup's certificate authority (CA) to the tunnel, and is a valid one available? If a token is needed and no valid one exists, skip the plain rerun. The procedure to follow is running setup with a new setup token, which replaces a token that is missing or that setup failed with.